Code Review, the Claude Code feature that checks pull requests (PRs) for bugs, had run internally at Anthropic for months when the company published its results in March 2026. On large PRs, meaning over 1,000 lines changed, 84% got findings, averaging 7.5 issues. On small PRs under 50 lines, 31% got findings, averaging 0.5 issues. Engineers marked less than 1% of findings as incorrect.